**Pull request template: upgrade the `anthropic` Python SDK from 0.x to 1.x**

Fill in each part before requesting review.

**1. Hit classification.** Attach the inventory of search hits. Every hit gets exactly one label, assigned before any file was edited:

- [ ] SDK call site: edited
- [ ] Unrelated use of the same name (for example `urllib.parse` or a pydantic `.parse_obj`): left alone
- [ ] Test: edited, and it still checks something meaningful
- [ ] Docs, README snippet or notebook inside the agreed scope: edited

**2. Python version.** SDK 1.x needs Python 3.10 or later. A 3.9 floor can sit far from the dependency manifests, so confirm that you searched for `requires-python`, `python_requires`, `python-version`, `py39` and `3.9` in:

- [ ] manifests
- [ ] CI config
- [ ] `tox.ini` and `noxfile.py`
- [ ] `.python-version`
- [ ] every `Dockerfile`

Dropping 3.9 is the project owner's decision. Put that change in its own hunk and name it in the description.

**3. Pins.**

- [ ] `anthropic` entries in manifests and lockfiles are updated.
- [ ] Both spellings, `httpx-aiohttp` and `httpx_aiohttp`, were searched. If that pin existed only so `DefaultAioHttpClient()` worked, it is removed, since the aiohttp transport ships inside SDK 1.x.

**4. Notebooks.** Skip this part if no `.ipynb` file is in scope. A notebook is a JSON file, and text searches match inside its cell sources.

- [ ] Code strings in the cells are updated.
- [ ] `%pip install` lines are updated with them.
- [ ] Each notebook is still valid JSON.